A luthier named Ingrid has finished two repairs, a mandolin going to a customer across the country and a violin bow going abroad. She wants the lowest price for one and the most suitable service for the other, and the overseas parcel needs paperwork for the border.

The Shippo plugin for Claude covers both parcels. It lets users compare live shipping rates and pick either the cheapest option or the best one, so Ingrid can choose differently for each box. Once she has chosen, she can buy and print the labels, and Shippo handles domestic as well as international ones. Customs declarations, the forms that describe a parcel's contents when it crosses a border, are included. In practice she asks in plain language to rate-shop each parcel, picks from the rates, and then asks to buy the matching label.